Claude Desktop, when used through AWS, Google Cloud, or Microsoft Foundry, runs inference on the customer's cloud in the regions that the customer configures. Conversation history is stored locally. According to Anthropic's June 22, 2026 announcement, the customer also controls which endpoints data connectors reach and the aggregated telemetry that Anthropic receives.